Tomás maintains the logging for a document question-answering service. After a colleague's change, requests that carry a whole book log almost no input, and he fears the text is being dropped. The change added prompt caching in the Claude API, and cached content is reported in a separate usage field.

The Claude Cookbook tutorial from August 14, 2024 shows the same pattern. With `claude-sonnet-4-5` and the text of Pride and Prejudice marked with `"cache_control": {"type": "ephemeral"}`, the call that hit the cache reported 16 input tokens, 8 output tokens and 187,347 cache read tokens, and it still answered with the correct title. The book counted under `cache_read_input_tokens`, not `input_tokens`. Tomás logs both values from the Anthropic Python SDK response:

```python
print(f"Input tokens: {response.usage.input_tokens}")
print(f"Cache read tokens: {getattr(response.usage, 'cache_read_input_tokens', 0)}")
```